**Sketching a state machine for Claude's stream. What order do events arrive in, and do they nest?**

They nest in two layers. A request to the Claude Messages API with `"stream": true` returns Server-Sent Events (SSE), with message-level events forming the outer layer and block-level events the inner one. The stream begins with `message_start`. A content block then goes through `content_block_start`, `content_block_delta` and `content_block_stop`. After that, `message_delta` arrives, and `message_stop` is the last event. In outline, with indentation marking the inner layer:

```
message_start
  content_block_start
  content_block_delta
  content_block_stop
message_delta
message_stop
```

Your state machine should treat `content_block_stop` as the end of a block only, since two message-level events still follow it.